# Troubleshooting: the same keyword is rejected in one place and ignored in another

**Applies to:** structured outputs on the Claude API, covering both JSON outputs and strict tool use (`strict: true` on tools). The two share one set of JSON Schema limitations. Claude 5.5 and earlier models differ in some rules and limits.

**What you see.** A raw schema exported from a Python Pydantic model contains `ge` twice. One field draws a 400 error, and the other is accepted.

```json
{
  "copies": { "type": "integer", "ge": 1 },
  "discount": { "anyOf": [{ "type": "number" }, { "type": "null" }], "ge": 0 }
}
```

**Cause.** A small group of nonstandard keywords is judged by position: `example`, plus Pydantic's `ge`, `gt`, `le`, `lt`, `multiple_of`, `max_digits` and `decimal_places`. They return a 400 error only when placed on an object or next to `anyOf` or `$ref`, which is why `discount` fails. On `copies` the API accepts `ge` without enforcing it, so the lower bound isn't guaranteed.

**Related case.** Most other keywords that aren't part of JSON Schema, including OpenAPI's `nullable` and a custom `x-order`, return a 400 error that names the keyword. Look for their origin in Pydantic's `json_schema_extra`, Zod's `.meta()`, ArkType's `.configure()`, or an MCP server's schema passed along as a strict tool.

**Fix.**

1. Read the error response, since unsupported features return a 400 error with details.
2. Remove `ge` from `discount`, and validate both bounds in your own code.
3. For other unsupported constraints, consider an SDK helper. Most of them can transform such a schema.